**Q: Which Anthropic Python SDK method does the token exchange for Linked billing?**

There is none, because no SDK covers `auth.claude.com`. For Linked billing (Claude Platform OAuth, beta), you send a plain HTTP POST with a JSON body to `https://auth.claude.com/v1/oauth/token`. The `httpx2` package comes with the Anthropic SDK and does the job. Compare the callback's `state` with your stored one using `secrets.compare_digest` first. Below, `params` holds the callback's parameters, `code_verifier` is your stored PKCE secret, and `assertion_file` is the path to your client assertion.

```python
import secrets
import httpx2

if not secrets.compare_digest(params.get("state", "").encode(), state.encode()):
    raise ValueError("state does not match")

response = httpx2.post(
    "https://auth.claude.com/v1/oauth/token",
    json={
        "grant_type": "authorization_code",
        "code": params["code"],
        "code_verifier": code_verifier,
        "redirect_uri": "https://app.example.com/claude/billing/callback",
        "client_id": "clid_01ABcDeFgHiJkLmNoPqRsTuV",
        "client_assertion_type": "urn:ietf:params:oauth:client-assertion-type:jwt-bearer",
        "client_assertion": assertion_file.read_text().strip(),
    },
    timeout=10,
)
```

The callback's `iss` and `error` parameters need checking before the POST too.